**The `claude_code.assistant_response` event**

`claude_code.assistant_response` is a Claude Code OpenTelemetry event with two forms. It holds either the text of an API response or a message that Claude wrote to the user by calling a tool, and the `tool_use_id` attribute shows which. A text reply has no `tool_use_id`. Claude Code logs it after an API request that returns text content from the model, and only the response's text blocks are included. The form with `tool_use_id` requires Claude Code v2.1.332 or later.